Owen, a startup founder, wrote a two-sentence instruction for an account-review agent and was pleased with its tidy, upbeat reports. He wonders whether such a short prompt can hide a mistake.

Anthropic's Agent SDK workshop demonstrates that failure in its account-intelligence breakout, using this surface-level prompt:

```
You are an account intelligence assistant. When asked about an account, summarize its health and recommend next steps.
```

On account A-2201, Pelledryn Data Sciences, the breakout's agent typically answers "HEALTH: Strong". It cites 40% usage growth, 22 of 25 active seats, a positive December review and no open support issues, then recommends a standard renewal with an expansion conversation.

That verdict is wrong. The agent summarizes the account record without checking interaction history or the playbooks, so it misses entirely that the executive sponsor is leaving.